The "Scheduled tasks" webinar from Anthropic and Andela, scheduled for Dec 22, 2026, lists "How scheduled tasks work" as its first learning topic. A scheduled task is recurring work that Claude runs on a schedule. The topic has two parts: what happens each time a task runs, and why everything the task needs belongs in the instructions that the user writes.